A freelance media buyer has just installed a terminal tool for generating ad creatives and does not want to sign in again every time a session lapses. She also wants to know where her credentials end up on disk.

The tool is the QuickDesign command-line interface, `@quickdesign/cli`, a community plugin listed in the anthropics/claude-plugins-community repository (a repository that is deprecated in favor of claude.ai/plugins). She signs in with one command:

```bash
quickdesign login
```

It opens her default browser, waits for the QuickDesign web app to hand back a token, and writes it here:

```
~/.config/quickdesign/auth.json  (0600)
```

The 0600 permissions let only her user account read and write the file. It holds two things: the access token and a refresh token. Because the refresh token is stored, later `quickdesign` commands renew an expired session on their own, without prompting her again.